Up to 500 session resources (GitHub repositories, files or memory stores) and up to 50 vault IDs can be set on a Claude Managed Agents deployment in an update. Neither list is appended to: the array sent takes the place of the stored one, so a request carrying `["vlt_011CZkZDLs7fYzm1hXNPeRjv"]` leaves that as the only vault ID. An empty array or null empties either list. The parameters are `resources` and `vault_ids` on Update Deployment, the beta Claude API endpoint `POST /v1/deployments/{deployment_id}`.